Once a Claude Enterprise organization has signed out a person through the beta Admin API endpoint `POST /v1/organizations/users/{user_id}/sign_out`, any Enterprise Admin API key that the person created still functions. Stopping it takes a separate step, which is deleting the key. In claude.ai, open **Organization settings**, choose **API** (`https://claude.ai/admin-settings/api-access`), and find the key under **Keys**. A key that doesn't appear in that list is removed from the API keys page of admin.claude.com instead.